`/portfolio-rebalance-review` belongs to Anthropic's Claude for Financial Advisors plugin. The skill reviews performance, drift versus the IPS (investment policy statement) or model, and model mapping. It drafts a tax-aware rebalance plan, which is for the advisor to evaluate, and supplies alternatives on request. It also drafts a memo that documents the advisor's rationale.